An advisor asks for a client's private fund review with activity cut off at quarter-end, then wonders whether that date will also trim the lifetime totals and the valuations.

It does not. In the `/alts-brief` skill of Anthropic's Claude for Financial Advisors plugin, the read of the alts platforms (iCapital, Addepar or CAIS) is time-bounded in parts, and the dispatch of that read states a window for each part along with the schema:

- **Recent activity** covers the lookback window, ending at the advisor's cutoff date if one was given.
- **Commitment, called-to-date, paid-in, unfunded, each position's cumulative cash flows and the platform's performance metrics** are inception-to-date.
- **NAV** (net asset value) is the latest the platform reports.

Her quarter-end date therefore anchors only the recent activity. The cumulative figures still run from inception, and NAV is still the platform's latest.